Amazon Bedrock does not accept a token issued by your organization's OpenID Connect identity provider. For Claude Desktop on third-party (3P) to use such a token on Bedrock, a proxy that checks the token has to receive the requests, and its address goes in `inferenceBedrockBaseUrl`. The models have to be listed in `inferenceModels` as well. Both steps accompany the `inferenceIdpOidc` object, which defines the identity provider and has been available since version 2.7032.0.